Three methods gave a consumer-sector analyst three different share values, and he needs one number to publish for review. The Task 5 (Report Assembly) reference of Anthropic's initiating-coverage skill, in the equity-research plugin of anthropics/financial-services, handles this in a Valuation Reconciliation section. That section explains how the methods are weighted; the reference's example is discounted cash flow (DCF) 50%, comparable companies 40% and precedent transactions 10%. It then shows the weighted average calculation, a low/base/high valuation range and the final price target. One of the inputs is the Precedent Transactions section, included only if applicable, which covers transaction relevance, control premium analysis and a value per share. Both sections run 200-300 words. The 50/40/10 split is an example, so the analyst's report gives the rationale for whichever weights it uses.